Crossword Puzzle Maker, the Pagespool plugin listed in the Claude marketplace, returns each crossword as a sheet to print. That sheet has three parts: the grid, the clues and the answers. The answers are placed on the last page. A user gets this sheet by asking Claude for a crossword about a topic, a list of words or a person.